`--marketplace <source>` is an option of `claude plugin install` that was added in Claude Code 2.1.292. It works in two steps. First, it adds the named marketplace if that is needed, applying the same policy checks as `claude plugin marketplace add`. Then it installs the plugin from that marketplace.